**Q: Claude Security action in GitHub Actions: what's off limits in the workflow and in `claude_args`?**

At the workflow level, the Claude Security GitHub Action's rules prohibit four things. Do not use the `pull_request_target` trigger, do not reference a local action with `uses: ./...`, do not use `services:`, and do not start a server in the job.

The input `claude_args` holds arguments for Claude Code that are added after the action's own, and it has separate restrictions. Pass no `--settings` there. Also allow no git command, no `Skill` tool and no GitHub MCP tool. The input remains usable for other purposes, for example permitting a test command that auto mode's classifier denied:

```yaml
claude_args: --allowedTools "Bash(npm test:*)"
```